**Q: Our Claude Code dashboard shows usage numbers but nothing about pull requests. Our repos are on GitHub Enterprise Server, which I figured counts as GitHub. What's wrong?**

Nothing is broken. Contribution metrics, the public beta feature on Claude for Teams and Claude for Enterprise plans that reports PRs and lines of code shipped with Claude Code assistance, cover only repositories hosted on github.com. For repositories on GitHub Enterprise Server, the Claude Code analytics dashboard shows usage metrics only. Two other conditions give the same result: an organization with Zero Data Retention enabled, and an organization with customer-managed encryption keys. Contribution metrics aren't available to either, and their dashboards are also limited to usage metrics.